**Q: Quick check on srt writes: if a path is covered by both the allow list and the deny list, deny wins?**

Yes. In Anthropic Sandbox Runtime (`srt`), `denyWrite` takes precedence over `allowWrite`. This is the opposite of the rule for reads, where `allowRead` takes precedence over `denyRead`. Write access follows an allow-only pattern: writes are denied everywhere by default, and you must explicitly allow paths such as `.` or `/tmp`. An empty allow list means no write access. For example, these two entries in the `filesystem` object of `~/.srt-settings.json` allow writes in the current directory while blocking one folder:

```json
"allowWrite": ["."],
"denyWrite": ["~/sensitive-folder"]
```